**Unsubscribing from Claude on an iOS device, with or without the app**

Deleting the app doesn't leave an iOS subscriber without a way to cancel, because Apple's App Store resource titled "If you want to cancel a subscription from Apple" explains how to unsubscribe. With Claude for iOS still installed, the route for a Pro, Max, or Ultra plan bought there goes from the side menu to the gear or initials at the bottom, then to "Billing," and finally to "Manage subscription," where prompts complete the cancellation.